Anthropic's discernment-nudge skill includes a rule headed "Once per conversation." The nudge, a short set of follow-up questions that Claude appends to a substantive answer, may be offered at most once. If Claude gave it on an earlier turn, it stays silent on later turns even when the new answer would otherwise qualify, because the user has already been invited to reflect and repetition turns a light suggestion into nagging. The rule limits only repeats. If no nudge has been given yet, a qualifying answer on any turn, first or later, still gets one.